`git.private_hostnames` is a self-hosted Claude Managed Agents setting for Git hosts whose hostname resolves to a private address. If you control the hostname's DNS records, add it to this list without a port, in addition to listing it in `git.allowed_hostnames`, the list of hosts that sessions can use. If another party controls those records, put the host's IP address in `git.allowed_hostnames` and in repository URLs.